Mei runs a sales coaching firm and has commissioned an Android app for live sessions. She wants trainees to practise in small groups, type questions while the session runs, and show up in a report of who attended. Her developer needs to know which parts of Zoom's toolkit to build on.

The third Android scenario in the Meeting SDK skill of the partner-built Zoom plugin for Claude is a "Training/coaching session app", and it names those parts. The app uses breakout room flows, which fit Mei's small-group practice, and in-meeting chat flows, which fit the typed questions. For reporting, it tracks lifecycle events, and the scenario gives two uses for them: attendance and session analytics. Her developer would therefore record those events in the app and build the attendance report and session figures from them.